# Code review: parent IDs passed by position

The submitted helpers call organization methods of the Anthropic Python SDK, with `client` as the SDK client:

```python
client.organization.workspaces.members.remove(workspace_id, user_id)
client.organization.workspaces.rate_limits.update(workspace_id, rate_limit_id, **params)
client.organization.workspaces.service_accounts.retrieve(workspace_id, service_account_id)
client.organization.service_accounts.workspaces.remove(service_account_id, workspace_id)
```

**Finding.** All four calls copy the order of the IDs in the URL. The signatures are arranged differently: the last ID in the path is the positional argument, and the parent's ID follows a `*`, which makes it keyword-only.

```python
client.organization.workspaces.members.remove(user_id, workspace_id=workspace_id)
client.organization.workspaces.rate_limits.update(rate_limit_id, workspace_id=workspace_id, **params)
client.organization.workspaces.service_accounts.retrieve(service_account_id, workspace_id=workspace_id)
client.organization.service_accounts.workspaces.remove(workspace_id, service_account_id=service_account_id)
```

**Line 1** sends DELETE /v1/organizations/workspaces/{workspace_id}/members/{user_id} and yields a `MemberRemoveResponse`. Its siblings `retrieve` (GET) and `update` (POST) use that path, also take `workspace_id` by keyword, and return a `WorkspaceMember`.

**Line 2** posts to /v1/organizations/workspaces/{workspace_id}/rate_limits/{rate_limit_id} and returns a `WorkspaceRateLimit`. By contrast, `rate_limits.list(workspace_id, **params)` accepts the workspace ID positionally.

**Line 3** is a GET on /v1/organizations/workspaces/{workspace_id}/service_accounts/{service_account_id}. It returns a `ServiceAccountWorkspaceMember`, as does `update` (POST), while `remove` (DELETE) returns a `ServiceAccountRemoveResponse`. All three need `workspace_id=`.

**Line 4** reverses the roles, because the service account is the parent. `workspace_id` is positional, `service_account_id` is the keyword, the request is DELETE /v1/organizations/service_accounts/{service_account_id}/workspaces/{workspace_id}, and the result is a `WorkspaceRemoveResponse`.